**Upgrading a retry to fast speed costs the credit token**

Consider a Claude API request sent at standard speed and refused, after which your own code resends it to a fallback model with `speed: "fast"` newly added. That addition makes a credit token invalid. The reverse edit is safe: a request that was fast can lose its `speed` field and the token remains valid. Carrying `speed` over from the original request makes sense only when you have fast mode on the fallback model, and the retry then has to include any beta fast mode requires.